**Q: I have a vague memory of Anthropic shipping something that writes prompts for you. What was it, and when did it come out?**

That was the prompt generator, which Anthropic announced on May 20, 2024 as a feature of the Anthropic Console, its developer console. You describe what you want to achieve, and Claude writes a production-ready prompt template for that task. To build the template, Claude applies prompt engineering techniques such as chain-of-thought reasoning, which means giving the model time and space to collect its thoughts before it answers. Anthropic described the intended output as an effective, precise and reliable prompt.